**Q: Packages and run command for the OAuth-protected MCP server example in TypeScript?**

The TypeScript authorization example for the Model Context Protocol (MCP), protocol version 2026-07-28, needs three MCP TypeScript SDK packages, Express, the `jose` JWT library and Zod 4. Two development dependencies go in separately:

```bash
npm install @modelcontextprotocol/server@^2.3.0 @modelcontextprotocol/express@^2.0.2 \
  @modelcontextprotocol/node express jose zod@4
npm install --save-dev tsx @types/express
```

After installing, add `"type": "module"` to `package.json` and put your server code in a file called `server.ts`. Start it with:

```bash
npx tsx server.ts
```

The example fetches the authorization server's metadata at startup, so that server has to be reachable or the process exits.